# Troubleshooting: macOS endpoint security blocks Claude Code again after an update

**Symptom.** An administrator added Claude Code to the allowlist of a Mac's endpoint security software. It ran normally until a new version arrived, and now it is blocked again.

**Likely cause.** The rule identifies the program by something that differs between versions:

* **A file hash.** No two releases of Claude Code share a hash, so a hash rule describes one version only.
* **An exact path.** The binary's location moves from version to version under the native installer, under Homebrew, and inside the VS Code extension.

**Fix.** Rewrite the rule to match on the code signature, using both of these values:

* Team ID: `Q6L2SF6YDW`
* Signing identifier: `com.anthropic.claude-code`

A rule written this way continues to apply as Claude Code updates. It also covers two binaries at once, because the command-line tool and the copy shipped inside the VS Code extension carry the same Team ID and signing identifier. Note that `Q6L2SF6YDW` also appears on other Anthropic apps, Claude Desktop among them, while `com.anthropic.claude-code` is the identifier for Claude Code.

**Confirming that the blocked file is properly signed.** The macOS build is signed by "Anthropic PBC" and notarized by Apple. From the directory that holds the binary, run:

```bash
codesign --verify --verbose ./claude
```

Administrators who also look after Windows machines can run the equivalent check there with `Get-AuthenticodeSignature .\claude.exe`, where the signer appears as "Anthropic, PBC". These native signatures exist in addition to the release's signed `manifest.json` of checksums.